**Q: I'm new to this. How does the Prior Authorization Review Skill get from a provider's paperwork to a recommendation?**

That work happens in Subskill 1, called Intake & Assessment, the first of two subskills in the Prior Authorization Review Skill from Anthropic's Claude for Healthcare plugin. It collects the details of the prior authorization (PA) request: the member, the service, the provider, and the clinical documentation. From that documentation it extracts structured clinical data, and it maps the clinical evidence to the criteria in the coverage policy. It also performs a medical necessity assessment and generates a recommendation of APPROVE or PEND. The recommendation is a draft, which the payer professional reviews with its supporting evidence before the decision phase.